**Why dynamic workflows still run after an admin turns them off**

An admin may switch off dynamic workflows for Claude Code and then find that developers can run them anyway. This is possible when a session goes through an LLM gateway, meaning `ANTHROPIC_BASE_URL` points at one. The control that doesn't cover such sessions is the one on the Claude Code admin settings page (claude.ai/admin-settings/claude-code). A managed settings file or MDM policy is where workflows can be kept off for gateway sessions too.